To administer an agency's Claude for Government deployment, you work in a browser rather than in Claude Desktop or another Claude app, since those apps are where members chat with Claude. Go to your agency's Claude for Government address followed by /gateway and provide your work email. Selecting Continue hands you off to the sign-in page your agency normally uses, and once you are through it, a system-use notification appears for you to acknowledge. The site you have reached is the web portal.